Clarity Insights Skills - Automations.app, a Claude marketplace plugin with 17 Agent Skills for Microsoft Clarity, states its scope in its listing. According to that listing, the skills cover behavioral metric contracts, heatmap confidence, click and scroll diagnosis, conversion maps, content and user intent, performance and script errors, funnel evidence, cohort mix, export limits, and consent-aware CRO (conversion rate optimization) decisions.